**Option+P does nothing on a Mac**

Pressing Option+P to switch models in Claude Code, or Option+Enter to add a newline, may have no effect on macOS. The cause is that most terminals on macOS do not send Option as a modifier by default. Users of Kitty, Ghostty, and other terminals should search the terminal's configuration file for a setting that treats Option as Alt or as Meta, the old Unix name for that key. The terminal setting is usually labeled "Use Option as Meta Key".